**Resumable Messages: the token carries unfinished thinking forward**

Resumable Messages changes how a Claude API application continues thinking that hasn't finished. With the feature turned on, an unfinished `thinking` block is absent from the response's `content`. It also has no signature, and it can't be sent back in a later request. That leaves one means of continuing the block, which is the token.